**I'm the admin for our Claude Team plan. What do I have to do to turn on Code Review?**

Setup for Code Review, the Claude Code feature that reviews pull requests, takes three steps on the admin side:

1. Enable Code Review in your Claude Code settings.
2. Install the GitHub App.
3. Select the repositories that you want reviews to run on.

Anthropic made Code Review generally available for Team and Enterprise plans on October 15, 2026, so your plan type is covered. Once it is enabled, reviews run automatically on new pull requests.